Stage 6, Maintain, is where Anthropic's AI-native SDLC playbook closes the software development loop. A trigger such as a control-band breach (a monitored metric leaving its expected range), a ticket, a channel message or a schedule invokes Claude with no person in the invocation path. Claude diagnoses, acts only through gated routes, and writes what it finds as intent.md, a file that re-enters the pipeline and goes through the earlier stages. People triage and review that work, but they no longer have to start it.